**I assume the Zoom Phone call that gives a number to a user lives somewhere under `/phone/numbers`. Am I looking in the right place?**

No, the Zoom Phone API puts that operation under the user's path. A phone number is assigned to a user with a POST (`assignPhoneNumber`) and unassigned with a DELETE that also names the number (`UnassignPhoneNumber`):

```
POST   /phone/users/{userId}/phone_numbers
DELETE /phone/users/{userId}/phone_numbers/{phoneNumberId}
```

The two calls still belong to the Phone Numbers tag in the Phone reference of the Zoom plugin in Anthropic's knowledge-work-plugins repository, even though their paths begin with `/phone/users`. Note the capitalization when searching by operation ID, since `assignPhoneNumber` starts in lowercase and `UnassignPhoneNumber` starts with a capital. The base URL is `https://api.zoom.us/v2`.